A certificate that the tunnel rejects as untrusted, delivered to pods that are already serving, is the hazard to plan around when Argo CD manages an MCP tunnel stack in Claude Enterprise with your own certificate authority (CA). Say a teammate edits `tunnel.domain`, or the contents of the CA's Secret change, and a full sync follows while `setup.skip` isn't `true`. That sync can produce the untrusted certificate. The cause lies in the stack's setup component, which the sync runs and which has no means of checking either the domain or the CA against the tunnel.